**My report grouped by `tags.claude_apps[cost_code]` blends project spend with chat spend. Can I isolate the project share without abandoning this grouping?**

Yes. Keep the tag grouping and add `claude_project_id` as a second dimension in the same Usage and Cost Analytics API request. In the Python SDK:

```python
group_by=["tags.claude_apps[cost_code]", "claude_project_id"]
```

Then, for each tag value, sum the rows that have a project ID. That sum is the part of the value's cost that comes from claude.ai projects. Because this adds a dimension, check the limits on grouping by `tags.claude_apps` first. Reports with chat and session tags are in beta for eligible Claude Enterprise organizations.